**Token endpoint and token refresh in Claude connectors**

The OAuth token endpoint of a remote MCP server's authorization server does two jobs for Claude: it processes the initial code exchange, and it processes each refresh afterward. Claude triggers refreshes in two ways. A reactive refresh happens when Claude gets a `401` response. A proactive refresh happens ahead of time, as early as five minutes before the expiry that Claude has stored for the token.